**How speed-to-lead handles meeting times**

Speed-to-lead, a skill in Anthropic's Small Business plugin, instructs Claude to read the live calendar before offering a prospect any meeting time. The offered slots must respect working hours and travel time between jobs. If no calendar is connected, Claude is told to ask for the prospect's availability instead of inventing slots. The skill's gotchas file explains the cost of getting this wrong: offering a time that isn't free forces a second exchange and an apology, at exactly the moment fast response was supposed to be the advantage.